`max_list_cost` is the field inside a Claude Managed Agents (beta) session `budget` that holds the spending cap. It has two keys, `amount` and `currency`. The `amount` is a string counted in cents, so `"2500"` with `"USD"` means $25.00 rather than $2,500. Workflow runs count toward the same cap. The enclosing `budget` object has the type `limit` and is passed to `client.beta.sessions.create(...)` in the Python SDK.

```python
budget={"type": "limit", "max_list_cost": {"amount": "2500", "currency": "USD"}}  # $25.00
```